A small team building a recipe-planning app already pays for its cloud through AWS and wants Claude on the same account. The lead developer needs to know how many steps stand between her and a working setup.

Claude Platform on AWS fits: Anthropic operates it, and AWS supplies authentication, access control and billing. Getting set up runs through four phases, in this order:

1. Sign up on the **Claude Platform on AWS** service page in the AWS Console.
2. Finish setting up the Anthropic organization that the sign-up provisions.
3. Create a workspace and record its ID.
4. Sign in to the Claude Console, Anthropic's management interface at `platform.claude.com`.

She can treat these as a checklist. Sign-up redirects her to organization setup, and after that the AWS Console prompts her to create the workspace.